Employees turning to Claude as "an everyday thought and execution partner" was the sign that it had become a trusted collaborator, according to a company quote in the case study "Scaling AI for over 12K employees." The same quote said that in 2025 the company gave staff access to the leading AI tools and chose to "let the results speak for themselves." The company quoted was PayPal.